**Q: Claude Code on my Mac has no Glob or Grep tool. Broken install?**

Your install is behaving as designed. `Glob` and `Grep` are built-in Claude Code tools, but both are absent by default on macOS, Linux, and WSL, so a Mac session without them is normal. Where the tools are present, they do two different searches. `Glob` finds files based on pattern matching, so it tells Claude which files fit a pattern. `Grep` searches for patterns in file contents, so it looks inside the files. If you write a permission rule, hook matcher or subagent tool list that names `Glob` or `Grep`, remember that the tools are not there by default on those three platforms.